**`max_tokens` remains the enforced limit under a task budget**

`max_tokens` is the limit on output tokens that the Claude Messages API actually enforces, even when a beta task budget (an advisory token allowance for the agentic loop) is set. On reaching it, the response is truncated with `stop_reason: "max_tokens"`. For a hard cap on cost or latency, set both: `task_budget` as the pacing target and `max_tokens` as the absolute ceiling against runaway generation.

```python
# Python SDK
client = anthropic.Anthropic()

with client.beta.messages.stream(
    model="claude-opus-5-6",
    max_tokens=128000,
    output_config={"task_budget": {"type": "tokens", "total": 64000}},
    messages=[{"role": "user", "content": "Review the codebase and propose a refactor plan."}],
    betas=["task-budgets-2026-03-13"],
) as stream:
    response = stream.get_final_message()
```